**Sequential workflow command**

A sequential workflow command, as defined in the `advanced-workflows.md` reference of the command-development skill (plugin-dev plugin, Anthropic's claude-plugins-official repository), is a Claude Code slash command that guides users through a multi-step process. Four key features are listed for it: numbered steps for clarity, Bash execution for context, decision points for user input, and next action suggestions. The reference illustrates it with a pull request review command made of four numbered steps.